**Waiting for search indexes after seeding data for a Claude Managed Agent**

Atlas Search is eventually consistent, so an index does not necessarily reflect documents the moment they are seeded. The Python fraud-review notebook for Claude Managed Agents in the Claude Cookbook (June 22, 2026) accounts for this before running any retrieval. It builds any missing vector and Atlas Search indexes and waits until both can be queried and include the new documents. That step is `ensure_indexes`. Afterward `preflight` reports problems, each one is printed, and an assertion halts the run if any check failed.

```python
ensure_indexes(coll, dim=EMBED_DIM)
check = preflight(coll)
for issue in check["issues"]:
    print("PREFLIGHT:", issue)
assert check["ok"], "Fix the preflight issues above before continuing."
```